A platform engineer at a furniture manufacturer automated the setup of Claude's link to a private parts-inventory server. To save effort, he intends to have the quoting application send its Claude requests with the same kind of token that the setup job uses.

The link is an MCP tunnel on Claude Platform, a research preview feature for reaching private Model Context Protocol (MCP) servers. Programmatic setup relies on Workload Identity Federation, in which your stack mints short-lived API tokens from your identity provider, under a federation rule with the `workspace:manage_tunnels` scope. That scope gives no access to the Messages API, so his plan won't work.

To call the tunneled server through the Messages API with a federation token, the quoting application needs one for the tunnel's workspace with `workspace:inference` or `workspace:developer`. A Developer API key scoped to that workspace is another accepted credential.